A developer building a fleet-maintenance assistant has one signed token from the company's identity provider and assumes it can authenticate the back end everywhere that customer billing touches.

Linked billing, a Claude Platform OAuth beta feature, has the back end present a JWT in two places, and each checks the audience by its own rule. The first is federation, used for access to the Claude API. There the JWT must have the federation rule's audience, and a rule whose audience is blank expects `https://api.anthropic.com`.

The second is `auth.claude.com`, where the JWT serves as the client assertion in requests such as the authorization code exchange. That JWT must have exactly one audience: the app's **Expected audience**, found on its **Client authentication** tab. The developer should compare the two expected values before reusing one token.